**Sorting the list of a platform's user profiles**

To see its registered end customers in name order, a platform lists its Claude API user profiles sorted by `name`. That sort ignores letter case and places unnamed profiles at the end. If no sort field is chosen, the list is ordered by `created_at`. The direction is a separate choice between `asc` and `desc`. The sort field has the type `UserProfileListOrderBy`, and the direction has the type `UserProfileListOrder`.

```
GET /v1/user_profiles
```